**Claude Code voice dictation: how do I get the prompt to send as soon as I let go of the key?**

Use `autoSubmit`, a Boolean field in Claude Code's `voice` setting. It sends the prompt at the moment you release the dictation key. The field applies only in hold mode, the mode where you keep the key down while speaking and release it to stop.

```json
{
  "voice": {
    "enabled": true,
    "mode": "hold",
    "autoSubmit": true
  }
}
```

If your `mode` is `"tap"`, `autoSubmit` doesn't apply; there, you tap once to begin recording and tap again to send. Leaving `mode` out while `enabled` is `true` gives you hold mode. Dictation requires a claude.ai account.